Lena, a site reliability engineer, is preparing her team's Linear agent for production. On the form that registers her server for notifications she is tempted to tick everything, and she also has to decide which Anthropic workspace should host the agent.

The setup guide for the Linear × Claude Managed Agents quickstart advises against choosing "All events" for the Anthropic webhook. It says to subscribe only to the event types the bridge needs, which are `session.status_idled` and `session.status_terminated`. The advice follows from how these webhooks work: a workspace webhook fires for every session in the workspace, including those of other agents, scripts or teammates, and the handler has to filter them. For production, the guide suggests considering a dedicated Anthropic workspace, so that there are no unrelated sessions to discard.